**Any quick checklist for sanity-checking a Zoom Video SDK web integration?**

There is one in the video-sdk/web skill, which ships in the partner-built Zoom plugin for Claude in the anthropics/knowledge-work-plugins repository. The file is `RUNBOOK.md`, listed under the skill's Operations heading and described as a "5-minute preflight and debugging checklist" for Zoom Video SDK for Web work. It is separate from the skill's Common Issues document, `troubleshooting/common-issues.md`, which is where the skill sends you to find out what an error code means. Keep in mind that this skill covers custom video sessions in the browser, not embedded Zoom meetings.